**Code review: a script that Claude wrote for Programmatic Tool Calling**

Under review are lines from a Python script that `claude-sonnet-4-6` generated in the Claude Cookbook's November 24, 2025 example of Programmatic Tool Calling (PTC). With PTC, a Claude API feature, Claude's code runs in the code execution environment and calls tools from there.

```python
budget_tasks = [
    get_custom_budget({'user_id': emp_id})
    for emp_id in exceeded_ids
]
budget_results = await asyncio.gather(*budget_tasks)

for i, emp_id in enumerate(exceeded_ids):
    budget_info = json.loads(budget_results[i])
    actual_budget = budget_info['travel_budget']
```

**Calling convention.** The tool is treated as an async function, and its argument is a dict of inputs. `get_custom_budget` has one input, `user_id`, so a call for Carol White reaches the API response as `{"user_id": "ENG003"}`.

**Parsing.** The script passes each result to `json.loads` before reading any field. Only the parsed object, `budget_info`, is indexed by key.

**Where the decision is made.** After extracting `travel_budget`, the script tests it against the employee's travel total. That comparison runs as code inside the code execution environment.

**Ordering.** A reader who compares this script with the API response will see a mismatch. Here `exceeded_ids` was `['ENG001', 'ENG003', 'ENG007']`, yet the three Tool Use blocks in the message came back as ENG003, then ENG001, then ENG007. Parallel calls started from code are not necessarily listed in creation order. An application handling this response should not assume that the first Tool Use block belongs to the first ID in Claude's list, and should take the employee from the `user_id` in each block's input.